**Q: The PropertyMe plugin for Claude only brings over property records, right? Nothing about inspections or jobs?**

No, it covers more than properties. PropertyMe is an Anthropic verified plugin in the Claude marketplace, and its listing names five kinds of connected data: properties, jobs, tasks, inspections and contacts. Both inspections and jobs are therefore included. The listing's wording is "Connected data includes properties, jobs, tasks, inspections, contacts and more," and the closing "and more" means that those five categories are not the complete set. The listing gives the purpose of connecting PropertyMe to Claude as letting users access deeper insights and get more from their portfolios.